"Request and display settings" is the name of one of three kinds of latency lever for applications on the Claude API, where a lever is any change made to reduce waiting. The kind covers caching, streaming and thinking display. Its aim is to shorten the wait, or at least the part of the wait that anyone sees, without changing what the model can do. Streaming and thinking display work mainly on perception: they alter how long the wait feels more than how long it lasts.